# Troubleshooting: PR Steward hasn't pushed a commit

**Applies to:** PR Steward, the Claude Code agent that works on GitHub pull requests you open, in repositories where it's on.

**Symptom:** A check failed or a review thread appeared, and no new commit is on your branch. Several ordinary behaviors explain this. The defaults below apply when PR Steward has no other instructions, and they describe what it aims to do.

**It's waiting on purpose.** PR Steward can delay a push, for example while other checks are still in progress. Read its latest comments, because it announces the wait there.

**The job looked flaky.** When a job failed before any test ran, or the same commit passed it earlier, the default response is one re-run of the failed job.

**The failure is in code you didn't change.** The default to fix and push covers failures in code that the pull request touches. Check where the failure actually is.

**The review request is large or concerns design.** PR Steward replies to such a request and leaves the thread unresolved with nothing pushed. The exception is a reviewer who says which change to make, so ask the reviewer to name it. Small requests, such as renaming something or adding a test, are handled differently: PR Steward pushes the change and resolves the thread.

**The thread is an optional finding from Code Review.** For findings of this kind, PR Steward posts a reply and resolves the thread. Optional findings by themselves don't lead to a push, so a resolved thread with no commit is the expected result.